**Java shop here, and we'd rather keep Claude's memory files in cloud storage than on the app server's disk. What's the hook for that?**

Implement `BetaMemoryToolHandler` from Anthropic's Java SDK. Claude's memory tool is client-side, so the storage behind it is yours to choose: cloud storage works, and so do a database, encrypted files or plain files on disk. The helper takes care of the tool interface and the tool-use loop, the cycle of running Claude's request, returning the result and letting Claude continue.

Three other SDKs offer an equivalent:

- Python: subclass `BetaAbstractMemoryTool`
- C#: subclass `BetaAbstractMemoryTool`
- TypeScript: use `betaMemoryTool`

All of these live in the SDK's beta namespace, although the memory tool needs no beta header. Whatever backend you pick, reject paths outside `/memories`.